When a permission is taken away from a role-based access control (RBAC) custom role, the change is visible in the Claude Compliance API feed at `GET /v1/compliance/activities`. Every permission that a removal request names produces its own entry, even one the role did not have, which keeps the audit record complete across retries. The type on these entries is `rbac_role_permission_removed`, the counterpart of `rbac_role_permission_added`.